# Q&A: The Voiceflow plugin for Claude

**I saw Voiceflow in the Claude plugin marketplace. What is it for?**

The Voiceflow plugin, listed in the Claude plugin marketplace on claude.com, connects Claude to Voiceflow so that you can then build and improve agents with shared product guidance. Its listing sums this up as "Connect to Voiceflow, then build and improve agents with shared product guidance." The plugin is made of two kinds of parts. Connectors link Claude to Voiceflow's addresses, and skills cover particular kinds of Voiceflow work such as building, debugging or evaluating agents.

**Am I right that the Voiceflow plugin for Claude has just one connector, pointing at Voiceflow's main website?**

No, it includes two connectors, and they go to different addresses. The one named "Voiceflow" connects to mcp.voiceflow.com. The second, named "Voiceflow Knowledge", connects to www.voiceflow.com. So the www address that you have in mind belongs to Voiceflow Knowledge, and the connector that is simply called Voiceflow uses the mcp subdomain. Both appear under "What's included" on the plugin's page in the Claude plugin marketplace.

**Skill names in the Voiceflow Claude plugin?**

Six are listed on the plugin's marketplace page:

- `voiceflow`
- `voiceflow-build`
- `voiceflow-debug`
- `voiceflow-environments`
- `voiceflow-evaluations`
- `voiceflow-functions`

The first, `voiceflow`, is the general one, which answers product questions and routes tasks to focused skills. Each of the other five names adds a suffix that indicates its area: building agents and playbooks, diagnosing broken behavior, handling environments, running saved tests and evaluations, and writing function code.

**I'm brand new to all this and don't know which skill to start with. Is there one in the Voiceflow plugin for Claude that handles general questions and points me to the right place?**

Yes, that is the skill named simply `voiceflow`. It is for answering Voiceflow product and how-to questions, and it also covers building, customizing, deploying, inspecting and debugging agents and website widgets. According to its listing, it routes tasks to focused skills, so a broad request can be passed along to a more specialized one. The listing also says that the skill cites current documentation for facts.

**My understanding is that with the Voiceflow plugin for Claude, the build skill comes into play once I've explained what I want to make. Is that correct?**

Correct. The `voiceflow-build` skill is meant to be used after the user describes what they want to build, so your description comes first. Its job is to build new Voiceflow agents and playbooks or to extend existing ones. The skill also covers choosing the right architecture and connecting routing and tools. For example, a request to add a playbook to an agent that you already have falls within its scope, as does building one from the start.

**So my Voiceflow agent keeps sending people down the wrong path, and now and then a value comes back blank. Can the Claude plugin help me work out why?**

Those are two of the cases that the `voiceflow-debug` skill in the Voiceflow plugin for Claude is meant for. Its listing names four: wrong routing, failed tools, empty values and unexpected answers. Sending people down the wrong path is wrong routing, and your blank results are empty values. The skill diagnoses broken Voiceflow behavior from three kinds of evidence, which are configuration, traces and transcripts.

**I assume the environments skill in the Voiceflow plugin for Claude publishes my changes automatically after comparing them. True?**

That assumption is mistaken. The `voiceflow-environments` skill directs Claude to merge or publish only after the user confirms each action. The confirmation applies per action, so approving a merge is separate from approving a publish. Besides those two confirmed operations, the skill resolves Voiceflow environment aliases and drafts, clones environments and compares changes. Comparing changes is one of its functions, but a comparison does not replace your confirmation.

**We've shipped several Voiceflow agents and want more rigor around quality. What does the Claude plugin offer for testing?**

The relevant skill is `voiceflow-evaluations`, part of the Voiceflow plugin for Claude. It is for creating or running Voiceflow saved tests and evaluations, so it applies whether you are writing new ones or running those that you already have. It also covers defining quality criteria and interpreting test results. On that last point its description carries a qualifier: results are to be interpreted "without overstating coverage."

**When do I need custom code in Voiceflow, and which part of the Claude plugin deals with it?**

In the Voiceflow plugin for Claude, function code is handled by the `voiceflow-functions` skill. It is meant to be used when the logic cannot be handled by an existing integration or by one API request. If either of those simpler options does the job, that condition is not met. When it is met, the skill is for creating or debugging Voiceflow function code, sandbox behavior, fetch parsing, outputs and exit paths.